The OpenAI SDK compatibility layer, which lets OpenAI SDK code call the Claude API, leaves Claude's thinking out of its responses. The native Claude API differs here, since it can return summarized thinking. The layer also ignores `reasoning_effort`, the OpenAI request field, so setting it in a Chat Completions request has no effect on a Claude model called this way.